**How to prepare data for the inventory-planner skill**

The inventory-planner skill, part of Anthropic's Small Business plugin, builds reorder advice from sales history and stock counts. These steps cover what to hand it and how it treats that input.

1. **Pick a source.** Connect Shopify, which the skill prefers for sales and inventory levels, or use Square or NetSuite, which work the same way. If nothing is connected, supply a CSV of sales history and a stock-on-hand count, either as two files or as one file holding both. This fallback is fully supported, needs zero connectors and produces the same output. Counts taken on a clipboard qualify.

2. **Include every field.** Each item needs a SKU, name, units sold by date, current stock on hand, unit cost, unit price, vendor, and lead time if known. A missing lead time is requested once and then remembered.

3. **Know the date of the count.** The skill instructs Claude to state what date the stock figure is as of, since a count that is two weeks old yields a stockout date that is two weeks wrong.

4. **Identify distortions.** Where they can be identified, one-off events are left out of the sales baseline: a single wholesale order, a returned batch, or a stretch when the item was out of stock and could not sell. Empty-shelf days show zero sales without meaning zero demand, and counting them as zero demand leaves an item permanently under-ordered.

5. **Expect some items to get no date.** A stockout date is stock on hand divided by the higher of the 7-day and 28-day daily sales rates, because being early is cheap and being late loses the sale. Items without a reliable rate get no date. New items with two weeks of history and items whose sales were interrupted are listed by name as "not enough history."